To block the tools Claude uses to read VS Code's errors and warnings, one tool name isn't enough, because the Claude Code CLI and the VS Code extension's chat panel each use their own. List both as deny rules in `~/.claude/settings.json`:

```json
{
  "permissions": {
    "deny": [
      "mcp__ide__getDiagnostics",
      "mcp__claude-vscode__getDiagnostics"
    ]
  }
}
```

The same holds for hooks that should match either interface. The CLI's tool is `mcp__ide__getDiagnostics`, and the chat panel's tool, which needs Claude Code v2.1.285 or later, is `mcp__claude-vscode__getDiagnostics`.